**Conversion table for `expiresInSeconds` (Claude Files API, Anthropic PHP SDK)**

Product requirements usually state lifetimes in hours or days, while `$client->files->upload()` takes `expiresInSeconds`, a whole number of seconds counted from the moment of upload. Allowed values run from 3,600 to 7,776,000.

| Wanted lifetime | Seconds | Within the allowed range? |
|---|---|---|
| 30 minutes | 1,800 | No, it is below the minimum |
| 1 hour | 3,600 | Yes, the minimum |
| 1 day | 86,400 | Yes |
| 7 days | 604,800 | Yes |
| 90 days | 7,776,000 | Yes, the maximum |
| 180 days | 15,552,000 | No, it is above the maximum |

The one-day row, applied to text held in `$content`, becomes this call:

```php
use Anthropic\Core\FileParam;

$temporary = $client->files->upload(
    file: FileParam::fromString($content, 'report.txt', contentType: 'text/plain'),
    expiresInSeconds: 86400,
);
echo $temporary->expiresAt?->format(DATE_ATOM), "\n";
```

The `expiresAt` property reports the resulting expiry time. It is read with `?->` because it is `null` for a file with no expiry when `$client->files` is called without a beta header (SDK 0.43.0 or later).

Three limits apply to whichever row is chosen. The value is fixed at upload and cannot be extended or shortened afterward. A Claude message that references the file once it has expired fails, so the lifetime should cover the last planned request. Expiry is also not a guaranteed-deletion control. Anyone who intends to rely on it for data handling should first read the File expiration section at `https://platform.claude.com/docs/en/build-with-claude/files.md`.